**Where the settings go and where the instructions go**

Priya, a backend developer, pastes the same review checklist into Claude Code every morning. She wants to save it once, along with a note on when it applies, but she isn't sure how to keep the settings apart from the checklist.

A Claude Code skill fits: it is a `SKILL.md` file of instructions that Claude uses when relevant or that she runs with `/skill-name`. The file has two parts. The configuration is YAML frontmatter, a block of fields between two `---` markers at the top of the file. The instructions are Markdown, written after the closing `---`.

```yaml
---
name: review-checklist
description: Checklist for reviewing pull requests
---

When reviewing a change:
- Check that new code has tests
- Check that errors are handled
```

The opening `---` must be the first line of the file.